Setting or removing a tag on a claude.ai project identifies the category by name, for example `cost_code`. Adding a value to that category's list identifies it by an ID instead, for example `tkey_011CApj74oBi3YEPAowfXi4W`. Listing your tag keys returns both for each Claude Enterprise project tag key (beta): the name is in the `key` field, and the identifier is in the `id` field.